An operations analyst at a retailer cares about a single kind of event, new API keys, but he downloads the organization's whole Claude activity history and discards nearly all of it in a script.

The Claude Compliance API can do the filtering. `GET /v1/compliance/activities` takes an optional `activity_types[]` query parameter, an array of type names chosen from over 700 types:

```
GET /v1/compliance/activities?activity_types[]=api_key_created
```

Each type returns additional fields, which the response `data` schema lists, so he can check there before parsing the results. One restriction applies: `activity_types[]` cannot be combined with `exclude_activity_types[]`. A request uses one of the two parameters, not both.